So that commands follow how a team actually works, a setup interview records the user's practice in a plain-text file, which is read on every use. No answer given during the interview is permanent, because all of them can be changed afterwards. This is how the orientation in the cold-start-interview skill describes setup for privacy-legal, a plugin in the anthropics/claude-for-legal repository. By the same account, the plugin keeps a processing-activity register, privacy impact assessments (PIAs) and data processing agreement (DPA) reviews for each activity, and a practice profile made up of the DPA playbook, PIA house style and regulatory footprint.